Suppose one team runs Claude API clients on Container Apps and another runs them on Azure Kubernetes Service. Both follow one outline. The tenant gets a single app registration that stands for the Claude API audience. Each workload then gets the identity suited to its platform. On the Anthropic side, someone registers the tenant's Microsoft Entra issuer, creates a service account and writes a federation rule against the token's claims. Last, the running workload trades its Entra token for an Anthropic one. These four stages make up Workload Identity Federation (WIF) with Microsoft Entra ID.